**I turned on Auto yesterday. Where do I see how it's being used, and should I worry that the spend numbers are empty?**

Go to Analytics and select "Auto model" in the sidebar. That page tracks your organization's use of Auto, the model router in unified Claude, which is in beta for Enterprise plan organizations.

Missing numbers after one day are probably just the normal delay. Usage and cost data can take up to a couple of days to appear once Auto has been turned on. One other possibility to keep in mind is that Analytics for Auto isn't available for some organizations.